An inventory developer, Aisha, wants Claude's sessions to read and update records on her service but not remove them. She first considered passing null for the methods, reading it as "use the safe default".

In Create Bundle Domain, the beta Claude API endpoint that adds a network rule to a Claude Tag Bundle, null in `match.methods` means every method, `POST` and `DELETE` included. Omitting the field is different: an allow then gets `GET`, `HEAD` and `OPTIONS`, and a block gets every method. The accepted values are `GET`, `HEAD`, `POST`, `PUT`, `PATCH`, `DELETE` and `OPTIONS`.

Neither null nor the default suits Aisha, so she writes an explicit list without `DELETE`:

```json
{
  "action": {"type": "allow"},
  "match": {
    "hosts": ["example.com"],
    "methods": ["GET", "HEAD", "OPTIONS", "PUT", "PATCH"]
  }
}
```